Diego's Model Context Protocol (MCP) server renders architectural drawings in the background. He labels every reply about a background job with `resultType: "task"`, including status checks, and a colleague flags it in code review.

The colleague is right under the MCP Tasks Extension (SEP-2663, created 2026-04-27, Final). The `"task"` value marks `CreateTaskResult`, the handle that a server returns to `tools/call` in place of the standard result. A reply to the polling method `tasks/get` is that method's standard result shape, so its `resultType` MUST be `"complete"`, whatever the task's `status` is:

```typescript
type GetTaskResult = Result & DetailedTask;
type UpdateTaskResult = Result; // empty acknowledgement
```

`DetailedTask` is the union of the working, input-required, completed, failed and cancelled task shapes. `UpdateTaskResult`, the reply to `tasks/update`, likewise MUST use `resultType: "complete"`. SEP-2663 is a historical record; the current MCP specification is authoritative.